**Are all retries equal as far as Claude's thinking signatures go?**

No. Preserved thinking on the Claude API (Claude Mythos 5.1, Sonnet 5.5+, Claude Haiku 5.5 and other supported models) compares each `thinking` block with its prefix: the system prompt, tool set and messages before it. A plain retry leaves that prefix unchanged. So do a regenerate, a rewind, a restored checkpoint, a branch, and editing and resubmitting the latest turn. These are Tier 0 and need no fix.

An unrecorded strip-and-retry is different. It is a Tier 4 ("stop") cause, in the same class as a missing predecessor. Neither has a workaround, so the harness has to stop doing them.